A legal operations analyst named Tomás wants to know what information each dispute record will hold before his team starts logging matters with Claude.

He can read it off the example row in the `/matter-intake` skill of the litigation-legal plugin, part of Anthropic's claude-for-legal repository. That `_log.yaml` row, filled with sample data, has these top-level fields: `id`, `name`, `type`, `role`, `counterparty`, `jurisdiction`, `status`, `stage`, `source`, `outside_counsel`, `conflicts`, `risk`, `materiality`, `exposure_range`, `internal_owners`, `legal_hold`, `related_matters`, `opened`, `next_deadline`, `last_updated` and `path`.

The `id` is the matter slug, a lowercase hyphenated name ending in the year, and `path` is the matter's folder, `matters/[slug]/`. An excerpt of the sample shows both:

```yaml
- id: acme-v-us-2026
  name: "Acme Corp v. Company"
  type: contract
  role: defendant
  path: matters/acme-v-us-2026/
```